**Our connector came back "Not approved." Is that final?**

I'd assumed we got a single attempt at Continue with Claude, and the Console doesn't tell me much.

**Answer:** It isn't final. When the **Sign-up with Claude** column in the Claude Console reads **Not approved** for your connector, you can request the review again.

To learn the reason, contact [Anthropic support](https://support.claude.com/en/articles/9015913-how-to-get-support). This review is what Anthropic does before turning on sign-up from your connector, the dialog box that offers **Continue with Claude** to people adding it, within the Signing in with Claude beta.